An engineer maintaining a firm's report templates keeps seeing a large gap between each section title and the text beneath it, right around the thin gray line.

The tear-sheet skill in the S&P Global plugin, in Anthropic's anthropics/financial-services GitHub repository, explains the cause: a line inserted as a separate paragraph adds its own before and after spacing, producing excess whitespace. The skill instead renders the thin #CCCCCC rule as a bottom border on the header paragraph itself. In docx-js, the library that builds the Word file, that is:

```javascript
paragraph.borders.bottom = { style: BorderStyle.SINGLE, size: 1, color: "CCCCCC" }
```

It forbids both a separate horizontal rule added with `doc.addParagraph()` and `thematicBreak`. Spacing is 12pt before the header paragraph, 0pt after it, so the rule sits tight against the text, and 4pt before the next content element.